**Q: Didn't Claude Code 2.1.288 fix it so old conversations keep the model's earlier thinking on resume? I have some from 2.1.285 that I still reopen.**

That fix existed, but it was later taken out. The 2.1.288 fix kept the model's earlier thinking when you resumed a conversation started on 2.1.286 or earlier. Claude Code 2.1.318 (November 4, 2026) removed it.

Your conversations from 2.1.285 fall in the affected range, so their earlier thinking can now be dropped when you resume them. What matters is the version on which the conversation was started: the removed fix covered those begun on 2.1.286 or earlier. Don't count on the earlier thinking being preserved when you reopen one of them after that removal.